An asset with no computed `next_deadlines` has either missing data or a jurisdiction whose rules the ip-legal portfolio skill doesn't know. A `lapsed` asset that nobody has marked `abandoned` or `cancelled` should be revived or given an updated status. A deadline sitting in `grace` is costing a surcharge, though action taken now prevents lapse. Finding these three conditions in the portfolio register is the job of the deadline hygiene check, part of `/ip-legal:portfolio --audit` in Anthropic's claude-for-legal repository.